An IT administrator, Beatriz, keeps emailing developers a link to the company's code guidelines, and the emails go unread. She would like the reminder to appear where people begin their work.

Claude Code can show it at startup through the `companyAnnouncements` setting, an array of strings. The key is unset by default, so no announcement shows until someone adds one. It is allowed in any settings file: user, project, local, or the managed settings her organization deploys.

```json
{
  "companyAnnouncements": [
    "Welcome to Acme Corp! Review our code guidelines at docs.example.com"
  ]
}
```

Beatriz can list several messages. With more than one entry, users can see a different one, picked at random, at each launch after their first, so she shouldn't rely on the messages appearing in sequence.